Agents in Claude Managed Agents (beta) are reusable and versioned, so starting a session raises the question of whether to name a version as well as an ID. To name one, pass an object holding `type`, `id` and `version`. To give only the ID, pass `agent: agent.id`. Both values are valid for `agent` on `client.beta.sessions.create` in the TypeScript SDK, next to the `environment_id` of the environment. The agent has to exist before the call.

```typescript
const session = await client.beta.sessions.create({
  agent: { type: "agent", id: agent.id, version: agent.version },
  environment_id: environment.id,
  async_tools: { type: "enabled" },
});
```